`/desktop` is a Claude Code command that copies the user's session to Claude Desktop. Since the week of December 14–18, 2026, it can be used by people who sign in to Claude Code with an API key or a Console account. The command asks the user before it copies anything.

```
/desktop
```